While building an inventory of her company's AWS resources, a cloud administrator finds an ARN on one Terraform-managed container of agent memories and an empty value on another. She has three questions: what does the ARN point to, can it change, and is the empty one a fault?

The attribute is `resource_arn`, a read-only string on the `anthropic_beta_bedrock_memory_store` resource of the Anthropic Terraform provider, which manages memory stores on Amazon Bedrock. It is the ARN of the memory store itself, not of an IAM role, so she should not file it among her roles. It never changes, so the value in her inventory stays correct.

The empty value is expected in one case: `resource_arn` is null for a store that was created without one. Her inventory should allow for that null, and it can record the store's unique `id` (`memstore_...`) as well.